A small agency builds ordering assistants for bakeries, and every client has a separate Claude organization. The setup guide for pipeline access is a folder of annotated screenshots, and no two clients end up configured alike.

This is a case for Claude Platform's Admin API over clicking through the Claude Console. It manages Workload Identity Federation (WIF) resources programmatically, so the configuration can live in infrastructure as code, be provisioned from CI, and be reproduced across organizations.

One manual step remains in each organization. A person creates a single federation rule in the Console that grants one trusted workload, such as a GitHub Actions workflow in the agency's infrastructure repository, the `org:admin` OAuth scope. That workload then manages federation issuers and every workspace-scoped federation rule through the API.